When branches are deleted on a remote repository, their local copies can remain behind. Clearing those leftover local branches is a job handled by one command in the Commit Commands plugin listed on claude.com: running `/clean_gone` removes the local branches whose remote versions have been deleted.